**`_meta.ui.csp.resourceDomains` in an MCP App**

`resourceDomains` is part of the `_meta.ui.csp` allowlist on an MCP App's UI resource. It must include `https://assets.claude.ai` for `applyHostFonts`, the SDK helper that injects the host's `@font-face` rules, to load Anthropic Sans. The field also adds each listed origin to `script-src` and `style-src`, so only origins trusted to serve executable code belong in it.

```ts
_meta: {
  ui: {
    csp: { resourceDomains: ["https://assets.claude.ai"] },
  },
},
```